Microsoft Entra ID access tokens are one way to authenticate to Claude in Microsoft Foundry, sent in the `Authorization: Bearer {TOKEN}` header. These tokens typically expire after 1 hour. If a request authenticated this way fails with `401 Unauthorized`, confirm that the token is valid and that it has not passed its expiry.